After cloning a repository that includes a shared MCP server, a teammate's first interactive Claude Code session there brings up a request to approve that server. Normally the server stays unstarted in interactive sessions until approval is given. This applies to servers saved at project scope in `.mcp.json`. Be aware that single-prompt runs behave differently: project MCP servers launch immediately, with no approval asked, when Claude Code is invoked as `claude -p`.